**Do I really need all three usage fields for capacity planning?**

*I track spend and rate limits for our Claude API service. One number would be easier to chart, and caching is working well.*

Track all three, and the fact that caching works well is the reason. When prompt caching is effective, `input_tokens` is typically much smaller than the total input you send, because it counts only tokens after the last cache breakpoint. The rest appears in `cache_read_input_tokens` (retrieved from the cache) and `cache_creation_input_tokens` (written to a new entry). A request with 100,000 tokens read from cache and a 50-token message shows `input_tokens` of 50 while processing 100,050 tokens. That breakdown matters for understanding both costs and rate limits.